**Where Claude Code keeps what it learns on its own**

Some useful project knowledge turns up only during the work: the command that builds the project, an insight gained while debugging, or a preference revealed when the developer corrects something. In Claude Code, learnings and patterns of this kind are written down by Claude rather than by the user. The feature that holds them is called auto memory. Rules the developer authors, such as coding standards, belong instead in CLAUDE.md files.